# Decision guide: when the board-minutes skill proceeds, asks or stops

The board-minutes skill, part of the corporate-legal plugin in Anthropic's claude-for-legal repository, drafts minutes of board and committee meetings. Four conditions decide whether Claude continues, asks the user something or halts.

**Are matter workspaces enabled?** The answer is under `## Matter workspaces` in the practice-level file, `~/.claude/plugins/config/claude-for-legal/corporate-legal/CLAUDE.md`.

- If `Enabled` shows `✗`, Claude proceeds on practice-level context. In-house users have this setting by default.
- If workspaces are enabled but no matter is active, Claude asks: "Which matter is this for? Run `/corporate-legal:matter-workspace switch <slug>` or say `practice-level`."

**Does that file record a minutes format?**

- If it does, the format is loaded and work continues.
- If it does not, cold-start, the plugin's setup interview, has to run first. A generic format is not an allowed fallback.

**Did the calendar search return meetings?**

- If it did, Claude presents the list and asks which meeting the minutes are for, or whether it is a different one.
- If the calendar connector is not authorized, or it returns nothing, Claude asks the user directly for the meeting, the date and the type, meaning full board or which committee.

**Was quorum present?** Quorum is the attendance required for the meeting to be valid.

- If it was, work toward the draft continues.
- If it was not, Claude must stop and flag the problem before drafting. The instruction reads: "Do not produce minutes that imply a valid meeting occurred." The question goes to outside counsel, because the skill says the remediation path depends on the state of incorporation and the nature of the action. The paths it names are ratification, re-meeting, written consent or some other route.